Predictions of future cashflow and net worth are available to PocketSmith users working in Claude, and they come from PocketSmith's own forecasting engine. A user planning ahead can also manage budget events, the entries that PocketSmith says map out a user's future. Both planning abilities are provided by PocketSmith Complete Access, the connector that links Claude to live PocketSmith data.